Sam's team lets patch-level updates from their bot land automatically once checks turn green. One such update has a failing test, and Claude, which usually steps in, hasn't touched it.

The pause is deliberate. PR Steward, the Claude feature that attempts to fix failing checks, doesn't start by itself on a listed bot's pull request that has GitHub's auto-merge on, because GitHub could merge the fix before anyone reads it.

A person with write access can start it on that pull request by commenting `@claude steward`. Sam should know what that permits: the fix can then merge before any person reads it. The repository's branch rules decide whether a review is needed first, so Sam checks that the default branch requires an approval, and a new approval after a push, before leaving the comment.